A decision step on the Claude Messages API may need both reasoning and a tool call at the end. With `thinking={"type": "adaptive"}` set, forcing the call costs the reasoning, because a forced tool call suppresses the thinking pass. The Sonnet decider in the Claude Cookbook's cost optimization guide (August 9, 2026) keeps its thinking by asking in plain words, through the system prompt, for exactly one action via the tools provided. Since nothing forces the call, its code records `"NONE"` if no `tool_use` block comes back. The parameter it deliberately leaves unset is `tool_choice`.